AppFolio Realm-X is a connector listed in the Claude marketplace. It links Claude to AppFolio so that an AppFolio user can get work done in AppFolio by asking Claude. The listing's tagline states the idea in one line: "Operate your portfolio directly from Claude." The listing also describes the connector as a way to extend the AppFolio experience to Claude.